# Worked example: converting a cURL call for Claude Models on Google Cloud (Anthropic managed)

A developer has a cURL command that posts to `/v1/messages` on `https://api.anthropic.com` with an `x-api-key` header and an `anthropic-workspace-id` header. The goal is to send the same message through Claude Models on Google Cloud (Anthropic managed), using project `my-project-id` and workspace `wrkspc_01AbCdEf23GhIj`.

**The URL.** The workspace-scoped base URL follows the pattern `https://claude.googleapis.com/v1/projects/{project}/locations/global/workspaces/{workspace}/invoke`. The developer fills in both values and appends `/v1/messages`.

**The credential.** The `x-api-key` header is removed. In its place goes `Authorization: Bearer` with an access token from Application Default Credentials. Where the gcloud CLI is installed, `gcloud auth application-default print-access-token` prints one.

**The workspace header.** The URL already holds the workspace ID, so `anthropic-workspace-id` is deleted.

In the result below, the shell variable `VERSION` holds the `anthropic-version` value from the original command.

```bash
BASE="https://claude.googleapis.com/v1/projects/my-project-id/locations/global/workspaces/wrkspc_01AbCdEf23GhIj/invoke"

curl "$BASE/v1/messages" \
  -H "Authorization: Bearer $(gcloud auth application-default print-access-token)" \
  -H "anthropic-version: $VERSION" \
  -H "content-type: application/json" \
  -d '{"model": "claude-opus-5-6", "max_tokens": 1024,
       "messages": [{"role": "user", "content": "Hello, Claude"}]}'
```

The token is generated inline each time the command runs. Access tokens are short-lived, so making a new one when needed is the right practice, and saving one for later is not.

Those three edits are the whole conversion. The JSON body stays as it was, any `anthropic-beta` header carries over, and streaming and the response behave as on the Claude API. A developer who sends large payloads should know one exception: the request size limit for Messages and Token Counting is lower here than on the Claude API.